When an experiment records both RNA-seq and ATAC-seq from the same cells at once, the result is called multiome data, and the two readouts can be analyzed jointly. For this job, the scvi-tools skill in Anthropic's bio-research plugin (part of the anthropics/knowledge-work-plugins repository on GitHub) has a dedicated reference built around a deep generative model. The model it uses for joint RNA and ATAC-seq analysis is MultiVI.